**The Windows broker redirect URI for Claude Desktop on 3P ends in our client ID, so I assume the macOS one does too. What do I substitute?**

Nothing. The macOS redirect URI for brokered sign-in is a fixed string, so enter it exactly as written:

```
msauth.com.anthropic.claudefordesktop://auth
```

Add it to the Entra ID app registration that the feature signs in against, under **Authentication**, on the **Mobile and desktop applications** platform. Only the Windows URI, `ms-appx-web://Microsoft.AAD.BrokerPlugin/APPLICATION_CLIENT_ID`, takes the registration's Application (client) ID. Brokered sign-in means the operating system's Microsoft sign-in component issues the token, and on a Mac that component is Intune Company Portal with the Microsoft Enterprise SSO plug-in.